**Pairing session: a first backup test on Docker Compose**

Tomás was testing a database backup of self-hosted Claude Managed Agents for the first time, and Ines was watching. The stack was running, and his terminal was in its Compose directory.

"I'll fill in our user and database names," he said. Ines stopped him: `$POSTGRES_USER` and `$POSTGRES_DB` are set by the `postgres` container and stay as written. The only things to replace are `cma-backup.agekey` and `cma_server-<old-version>.dump.age`, the paths of the backup key and the backup.

```bash
docker compose exec -T postgres sh -c 'psql -U "$POSTGRES_USER" -d postgres \
    -c "DROP DATABASE IF EXISTS ${POSTGRES_DB}_restored" -c "CREATE DATABASE ${POSTGRES_DB}_restored"' \
  && age -d -i cma-backup.agekey cma_server-<old-version>.dump.age \
  | docker compose exec -T postgres sh -c 'pg_restore -U "$POSTGRES_USER" -d "${POSTGRES_DB}_restored" --no-owner --exit-on-error'
```

The first attempt ended in an error, because Tomás had mistyped a path. He asked whether he had to remove the second database by hand before retrying. On Kubernetes he would, Ines explained, by running `DROP DATABASE <database>_restored;` and then creating and loading again. On Docker Compose the command opens with `DROP DATABASE IF EXISTS`, so he could fix the path and run it again.

The second attempt printed `DROP DATABASE` and `CREATE DATABASE` with no error after them, which is what a successful load looks like. Tomás suggested starting a server on the copy. Ines ruled that out, since it would rerun unfinished turns, call their inference provider and MCP servers, and could delete files stored through the Files API. They removed the second database instead:

```bash
docker compose exec -T postgres sh -c 'psql -U "$POSTGRES_USER" -d postgres -c "DROP DATABASE ${POSTGRES_DB}_restored"'
```